"API Key is invalid" (Error 3704) appears in the Zoom Meeting SDK for Web when the SDK Key is rejected. Three causes are given in the troubleshooting guide of the Zoom plugin from Anthropic's knowledge-work-plugins repository: a typo in the SDK Key, an SDK Key that comes from a different app type, and an SDK Key that has not been activated. The recommended solution is to verify that the key in use matches the SDK Key in Zoom Marketplace exactly.